An operations lead and a software engineer at a lending company want the same finance agent in different forms. She wants to add it to the Claude tools her team already pays for, while he wants to run it from code. Anthropic's ten financial services agent templates, announced on May 5, 2026, serve both, because every template ships in two forms. The first is a plugin for Claude Cowork and Claude Code, available on all paid plans, which suits the operations lead. The second is a cookbook for Claude Managed Agents, meant for firms that want to run the agent programmatically, which suits the engineer. Since each of the ten comes both ways, a template such as KYC screener or Month-end closer can be picked first and the form chosen afterward.